**Q: My understanding is that the Claude Office add-ins strip sensitive fields from telemetry, so our own OTEL collector only sees metadata. Correct?**

No. The allowlist filter that strips sensitive attributes runs on the Anthropic path, not on the path to your collector. In the standard custom OpenTelemetry collector setups for Claude for M365, meaning those not delivered by an administrator-managed settings document, all span attributes are included. They carry user-generated content: prompt text, tool inputs and outputs, and document URLs. Assistant response text is not included in these setups. Your organization owns the collected data. When you scope access controls and retention, treat the endpoint as containing prompt, document, mailbox, and calendar content.